"Can my ordering system just send me the numbers by itself every week?" asks Priya, who owns a bakery that supplies a few cafés. She has clicked through the menus and can't tell whether such a feature exists, or what it would be called.

What she is describing is a scheduled export, a report emailed or a CSV file dropped automatically on a daily, weekly or monthly timer. Anthropic's small-business plugin includes a build-connector skill, and its discovery guide tells Claude where in a tool to look for this feature. It names four places: reporting settings, scheduled reports, subscriptions and automated delivery. If Priya's system has the feature under one of those headings, she sets it up in her own settings, and nothing needs to be connected on Claude's side. Checking for it is the fourth step in the guide's discovery order.